A QA engineer runs Claude Code from a scheduled script each night, with no one at the keyboard. Telemetry from those runs never arrives, and she wonders where a warning could even appear without a terminal interface.

It goes to stderr. `otelHeadersHelper` is the script that supplies headers for Claude Code's OpenTelemetry export. In an interactive session, its failure shows as a terminal notification. In non-interactive mode with `-p`, Claude Code prints the same failure on stderr instead, in different words:

```text
otelHeadersHelper failed (OpenTelemetry export headers unavailable): <error>
```

She saves the job's stderr and looks for that line, where `<error>` stands for the failure detail. The repair is the same in both modes: the script must exit 0 within 30 seconds and print a JSON object of string header values on stdout.